A drone survey company's developer copied the expiry from each incoming sign-in JWT onto the token that his server issues. Now every agent credential dies in under a minute, and he wonders whether that is required.

It isn't, because two objects with separate lifetimes are involved. The incoming JWT is a workload authorization grant, which Anthropic signs to identify an agent in Claude Managed Agents. The feature is in beta and available by request. A grant expires at most 45 seconds after it's issued, and its `exp` claim is checked when the token endpoint verifies it.

The access token that the authorization server returns for the MCP server has its own lifetime, which the server reports in `expires_in`. A response with `"expires_in": 300` is one example. The server should always send that field so Anthropic can renew the token before expiry, using a newly signed grant.